**Avoiding too much test writing up front**

Before a skill has been run against any tests, its author has no results to learn from, so a large investment in test design is premature. Two or three prompts, each with an expected output, are enough for a first pass, and the collection can grow afterward. This is the recommended starting point for Agent Skills evals, the structured evaluations that measure how well a skill performs: begin with 2-3 test cases.